Deciding which parts of a project to hand to a collaborator and which to keep is one concern that surrounds the work. Carrying responsibility once that work goes out into the world is another. Anthropic's AI Fluency Framework, also known as the 4D Framework, places both concerns in its outer loop, formed by the competencies Delegation and Diligence.